**Building charts with Claude's Better Stack plugin: chart-generation gets loaded first, before any queries, right?**

No, the order is the reverse. The chart-generation skill in the Better Stack plugin is meant to be loaded right before creating charts, after the queries have been built with the plugin's query skills. Its Claude marketplace listing describes it as a "complete reference for chart types, units, and settings on Better Stack dashboards." The intended sequence is therefore to build the queries, then load chart-generation, then create the charts.